Being on the claude.ai Team plan and holding an individual Claude Console account are two situations that block programmatic organization management. In the Team plan case, the way forward is the company's Claude Console organization, if it has one. The individual account, which can't create an Admin API key, needs to set up an organization at `platform.claude.com/settings/organization` first. Claude Console and Claude Enterprise organizations are the two types with access to the Admin API.